**Older agent versions and tools overrides at session start**

An older agent version and a tools override are the two session-start choices that keep an `always_ask` update from reaching a new session in Claude Managed Agents on Amazon Bedrock (beta). A session that names an older version isn't affected by the update. A session with a tools override replaces the agent's tools, so the override needs its own policy:

```json
{"type": "always_ask"}
```

Set it on the toolset's `default_config.permission_policy` (Java, PHP: `defaultConfig.permissionPolicy`; C#, Go: `DefaultConfig.PermissionPolicy`) and on each `configs` (C#, Go: `Configs`) entry in the override that names another policy.